**A tool call fails with "needs additional permissions"**

Halfway through a task, support lead Andre asks Claude Code to do something new in his ticketing system. The call fails, he signs in again, and it fails the same way.

When a Model Context Protocol (MCP) server returns a 403 `insufficient_scope` for a tool call, the call can fail with a `needs additional permissions` message that names the scope, the OAuth permission the server wants. The server then shows as needing authentication in `/mcp`.

Signing in again didn't help because Andre's config sets `oauth.scopes`, and Claude Code requests that pinned list whenever he authenticates. The scope named in the message isn't on it. To get the missing scope, he follows three steps in order:

1. Add the scope to `oauth.scopes`.
2. Restart Claude Code.
3. Run `/mcp` and authenticate the server again.